**Q: I want to cite Anthropic's report on how people check Claude's output. That was an analysis of thousands of chat logs, right?**

No, that description fits a different report. "Anthropic Education Report: How people check Claude's work" asked people directly: 129 Claude Academy participants were asked what discernment looks like when they work with Claude. Discernment is one of the four Ds of the AI Fluency framework, along with Delegation, Description, and Diligence.

The report you may be thinking of is "Anthropic Education Report: The AI Fluency Index", which measures 11 observable behaviors across thousands of Claude.ai conversations. Both are in Claude Academy's "Collaborating with AI" collection. When citing the one on checking Claude's work, give the group as 129 Claude Academy participants.